Sign-off gates in the Claude Code Migration Kit work simply: a workflow runs its phase to completion, returns the evidence and exits, and the human signs off by kicking off the next phase. Every queue is defined by what exists on disk, so stopping is free and resuming is a re-invocation, not a recovery. When one of the kit's prompts says "use a workflow," it means running the phase as parallel subagents that complete and stop at the gate. In stock Claude Code, that is a Task/Agent fan-out.